**Q: We're an approved platform holding a copy of an eligibility list from the Claude API's User Profiles beta. How do we tell whether the newest version is still the one we have?**

Send `limit=1` to the List Eligibility Lists endpoint and compare the `id` that comes back with the `id` of the version you hold. The endpoint is:

```
GET /v1/user_profiles/eligibility_lists
```

It lists the versions of the eligibility list that the `policy` parameter names, newest first, so `limit=1` gives you just the newest version. A matching `id` means you already hold the newest version, and a different `id` means the newest version has changed. Only platforms that Anthropic has approved for this can make the call.